For a newsletter on coding tools, a writer has pasted three Terminal-Bench scores into one chart: one from Anthropic's cost measurements, one from the public leaderboard, and one from the Claude Opus 5.5 system card. The chart mixes different experiments.

Anthropic's cost runs, from August 27 to 28, 2026, used the 74 tasks of Terminal-Bench version 3.0, a terminal-agent benchmark. They ran on Claude Managed Agents at `high` effort, with a custom shell and a custom file editor in place of the platform's built-in tools. The system card reports Terminal-Bench 4.0 results from Claude Code at `max` effort. The cost-run scores are comparable with neither those results nor the public leaderboard.

The writer should chart the cost runs alone and caption their setup. Small gaps deserve caution too, since single runs swing by 5 to 11 points. Each score is a raw pass rate over 148 attempts per model.